**Questions and answers: Skillfully's mission and partners**

*What kind of company is Skillfully?*
It is a recruiting company, structured as a public benefit corporation, that is dedicated to creating a more meritocratic job market. It uses Claude to power job simulations in which candidates demonstrate their abilities.

*Did that mission affect its choice of AI provider?*
Yes. Anthropic's case study lists it as the second of two reasons Skillfully selected Claude. CEO Brett Waikart said, "It's not a small thing that Anthropic is also a public benefit corporation. We focus on human-centric hiring, they focus on human-centric AI."

*Which organizations help Skillfully reach underrepresented talent?*
The case study names CUNY, America Needs You and American Student Assistance. These partnerships open doors for historically underrepresented talent, particularly job-seekers like first-generation college students. Waikart described CUNY and America Needs You as community college and workforce development partners that are "preparing some of the most talented, skilled, aspiring workers in the country."

*Which employers partner with it?*
Ernst & Young and Athena are among the employers that work with Skillfully to transform how they hire.

*Is there evidence that candidates found this way get hired?*
The case study reports that candidates identified by their demonstrated skills were 10x more likely to convert to full-time hires than those surfaced by conventional resume-driven methods.